**Q: Still finding my way around Claude Code. How do I find a setting quickly, see which update channel I'm on, and view stats for just the past week?**

Claude Code 2.1.6, released January 13, 2026, added something for each of those:

- **Finding a setting:** the `/config` command gained search, for quickly filtering settings.
- **Update channel:** `/doctor` gained an Updates section showing the auto-update channel and the available npm versions (stable/latest).
- **Stats by period:** `/stats` gained date range filtering. Pressing `r` cycles between Last 7 days, Last 30 days, and All time.

For the past week, open `/stats` and press `r` until the range shows Last 7 days.